"Confirm Event/State Handling" is step four of the Meeting SDK React Native preflight runbook in the partner-built Zoom plugin for Claude. It gives three instructions for a Zoom Meeting SDK app in React Native. Meeting and session state changes should be correlated with participant identity and role. Reconnect and waiting-room transitions should be handled explicitly. Callback, promise and event handlers should be kept idempotent, meaning safe to run more than once, to avoid duplicate actions.